An operations engineer at a logistics firm ran an internal service over HTTP and wanted the Claude Code plugin he was writing to connect to it. He did not know where such a connection is declared.

A Claude Code plugin configures external tool integration through the Model Context Protocol (MCP), and the configuration goes in the plugin's `.mcp.json` file. The example-plugin README in Anthropic's claude-plugins-official repository gives this template:

```json
{
  "server-name": {
    "type": "http",
    "url": "https://mcp.example.com/api"
  }
}
```

Each server is keyed by its name, here the placeholder `server-name`. Under that key sit a `type`, shown as `http`, and a `url`, shown as the placeholder `https://mcp.example.com/api`. The engineer created `.mcp.json` at the root of his plugin folder, where the example-plugin keeps it, and substituted the name and address of his own MCP server.